# Terminal walkthrough: a long cloud session with curl

The session in this walkthrough has many turns and large tool outputs. It is a remote session, meaning one returned by the Compliance API's remote session endpoints, which only Claude Enterprise organizations can use. The key in `x-api-key` is a Compliance Access Key scoped `read:compliance_user_data`; an Admin API key would get 403 Forbidden.

Start with the largest page and the most generous tool caps:

```bash
curl --fail-with-body -sS -G \
  "https://api.anthropic.com/v1/compliance/apps/sessions/remote/cse_01WpQrStUvXyZaBcDeFgHjK6/messages" \
  -H "x-api-key: $ANTHROPIC_COMPLIANCE_ACCESS_KEY" \
  -H "anthropic-version: 2026-10-21" \
  --data-urlencode "limit=1000" \
  --data-urlencode "tool_use_input_max_bytes=-1" \
  --data-urlencode "tool_result_max_bytes=-1"
```

Without `limit`, a page holds up to 100 messages, and 1,000 is the ceiling. Without the two cap parameters, each tool block is limited to 10,000 bytes. The value `-1` selects the server maximum, roughly 1 MiB for each string, whereas `0` fails with 400 Bad Request. Any block that a cap cuts short is marked `"truncated": true`.

One element of the `data` array looks like this:

```json
{
  "id": "csev_01BcDeFgHjKmNpQrStUvWxY4",
  "role": "assistant",
  "created_at": "2026-07-01T17:04:06Z",
  "content": [
    {"type": "text", "text": "I'll start by reading the spreadsheet...", "truncated": false}
  ],
  "sent_by_user_id": null,
  "content_unavailable": false
}
```

`role` is either `user` or `assistant`, and `content` can hold `text`, `tool_use` and `tool_result` blocks.

Next, read `next_page` in the response. If it has a value, repeat the request with that value in the `page` parameter, the same scheme that the remote session list endpoint uses. Do this even when far fewer than 1,000 messages came back, because a page ends early once the response hits its size limit. The transcript is finished only when `next_page` is `null`.